# Signing-key errors in the Claude Desktop apt setup: a reference

The Claude desktop app for Linux (beta) installs from Anthropic's apt repository, and apt relies on a signing key stored at `/usr/share/keyrings/claude-desktop-archive-keyring.asc`. Two commands download and inspect it:

```bash
sudo curl -fsSLo /usr/share/keyrings/claude-desktop-archive-keyring.asc https://downloads.claude.ai/claude-desktop/key.asc
gpg --show-keys /usr/share/keyrings/claude-desktop-archive-keyring.asc
```

A successful download produces no output at all. The messages below indicate a problem.

| Message | Printed by | Meaning | Action |
|---|---|---|---|
| A `curl:` error | the download | The key didn't download | Fix it before continuing |
| `No such file or directory` | `gpg` | The download failed or returned the wrong content | Confirm the network reaches `downloads.claude.ai`, download again, rerun `gpg` |
| `no valid OpenPGP data found` | `gpg` | Same as above | Same as above |
| `Permission denied` | `gpg` | Only root can read the key | Run the `chmod` command below, rerun `gpg` |
| `NO_PUBKEY BAA929FF1A7ECACE` | `apt update` | The key is missing or wrong | Redo the key setup |
| `is not signed` | `apt update` | Results from a root-only key | Make the key readable |

The permission case arises because apt reads the key as a non-root user. This command makes the file readable by all users:

```bash
sudo chmod a+r /usr/share/keyrings/claude-desktop-archive-keyring.asc
```

Some `sudo apt update` errors have nothing to do with Claude. A failure to reach or verify a repository added for a different app doesn't block `sudo apt install claude-desktop`. An error that names `downloads.claude.ai` does require starting the key and repository setup over.